# How to Expose config.json in a Zoom Meeting SDK for Windows Project

The zoom-meeting-sdk-windows skill, part of the partner-built Zoom plugin in Anthropic's knowledge-work-plugins repository, requires that a project's `config.json` can be seen and edited directly in Solution Explorer, the project tree in Visual Studio. The file holds `sdk_jwt`, `meeting_number` and `passcode`, and the skill's position is that developers should never have to search File Explorer for it.

**Before starting**, check the skill's prerequisites: Windows 10 or later, Visual Studio 2019/2022 or later, a C++ development environment, vcpkg for dependency management, and a Zoom app that has Meeting SDK credentials, meaning a Client ID and Secret. The skill sends anyone who needs help generating a JWT token to the zoom-oauth skill.

**Step 1: add the file to the project.** In the `.vcxproj`, include `config.json` as a `<None>` item and set `CopyToOutputDirectory` to `PreserveNewest`.

```xml
<ItemGroup>
  <None Include="config.json">
    <CopyToOutputDirectory>PreserveNewest</CopyToOutputDirectory>
  </None>
</ItemGroup>
```

**Step 2: place it in a Config filter.** A filter appears as a folder in Solution Explorer. In the `.vcxproj.filters` file, one item group declares a filter called "Config" with a unique identifier, and a second assigns `config.json` to it. Replace the placeholder with a GUID.

```xml
<ItemGroup>
  <Filter Include="Config">
    <UniqueIdentifier>{GUID-HERE}</UniqueIdentifier>
  </Filter>
</ItemGroup>
<ItemGroup>
  <None Include="config.json">
    <Filter>Config</Filter>
  </None>
</ItemGroup>
```

**Step 3: confirm the result.** Open the solution in Visual Studio. `config.json` should appear under a "Config" folder in Solution Explorer, where it can be opened and edited.